**Design note: where custom-role connector permissions are enforced**

On Claude Enterprise plans, custom roles can allow, require approval for, or block connectors and their individual tools for members whose role is "Custom." The check happens on Anthropic's servers. It therefore follows the member to every Claude surface that routes connector traffic through Anthropic, although the interface differs from one surface to the next.

- **Claude on web and desktop:** Enforcement is full. A blocked connector is hidden, a blocked tool is grayed out, and the personal approval menu offers nothing beyond the member's ceiling, which is the stricter of the organization-wide tool policy and the highest role grant.
- **Claude Cowork, cloud and desktop:** Coverage matches the web.
- **Claude Mobile on iOS and Android:** Blocked tools are removed from what Claude can see, and calls to them are rejected. Until interface updates ship, mobile connector settings may display a blocked tool as if it were active, yet the tool can't be used.
- **Claude Code:** A blocked tool appears as disabled and is rejected.

**Failure behavior.** Permissions may briefly fail to load. The member then sees a banner reporting that connectors couldn't load, along with a retry. The system denies in this state and never grants, so blocked tools still can't reach the connected service.

**Boundaries.** Only connectors that the organization has added under Organization settings > Connectors fall under these permissions. Two cases sit outside them. A connector that a member runs locally on their own machine isn't governed by role grants. Claude Cowork deployed on a third-party platform isn't governed either, and MDM is the control to use for those deployments.